Marco runs hour-long online cooking workshops and has two complaints for his developer: he wants high-definition video, and participants' screens keep going to sleep while their hands are busy. Both are settings passed when initializing the Zoom Video SDK for Web. The Zoom plugin, a partner-built Claude plugin in Anthropic's knowledge-work-plugins repository, documents an `InitOptions` interface with four optional booleans. `webrtc` enables WebRTC mode for HD, and `stayAwake` prevents screen sleep. `enforceMultipleVideos` forces multi-video mode. `patchJsMedia` patches JS media, and the reference recommends setting it to `true`. The object goes in the optional third argument of the client's `init(language, dependentAssets, options?)`.

```typescript
const client = ZoomVideo.createClient();
client.init(language, dependentAssets, {
  patchJsMedia: true,
  webrtc: true,
  stayAwake: true,
});
```